The code looks finished. A developer on a freight-brokerage assistant added this branch to the Python server that receives notifications from Claude Managed Agents, deployed it, and has never seen it run, although session notifications arrive daily:

```python
case "vault_credential.refresh_failed":
    alert_oncall(data.vault_credential_id)
```

One thing to check is the subscription. A Managed Agents webhook endpoint is subscribed per `data.type`, the field that names the kind of event, and it receives only the types it is subscribed to. An endpoint set up for `session.status_idled` alone never gets `vault_credential.refresh_failed`, whatever the handler is prepared to process.

Subscriptions are part of the endpoint's registration in the Console under Manage -> Webhooks, and there is no programmatic endpoint-management API yet. The developer compares the `case` branches in the handler with the event types subscribed there and makes sure that each branch has a matching subscription.